To keep an enriched lead as a contact, Claude is told to call `mcp__claude_ai_Apollo_MCP__apollo_contacts_create` with `run_dedupe: true`; this option is labeled "Save to Apollo". To put the lead into outreach, Claude first asks which sequence the user wants and then runs the sequence-load flow; this option is labeled "Add to a sequence". Both are next actions that the Apollo plugin's enrich-lead skill offers after showing the contact card.